A privacy program manager set up her legal assistant months ago. Her team has since rewritten its contract template, and she wants to know how to repeat the setup, and whether there is a lighter option for when only her connected tools change. In the privacy-legal plugin from Anthropic's claude-for-legal repository, the setup interview has one command:

```
/privacy-legal:cold-start-interview
```

Two arguments cover her questions. Adding `--redo` re-runs the interview; without it, an already populated practice profile (the plugin's CLAUDE.md file) is treated as configured and the interview is skipped. Adding `--check-integrations` only re-probes the integrations and asks no interview questions:

```
/privacy-legal:cold-start-interview --check-integrations
```

For the rewritten template she uses `--redo`, and for a change in connected tools she uses `--check-integrations`.